**rubocop and syntax_tree in anthropic-sdk-ruby**

rubocop and syntax_tree divide the style work in anthropics/anthropic-sdk-ruby, the repository of the Anthropic SDK for Ruby. rubocop both lints and formats the `*.rb` files. syntax_tree is used for formatting two other kinds of file, `*.rbi` and `*.rbs`, which are the files verified by the type checkers sorbet and steep respectively.